**When your own sandbox setting is overridden or uses Windows paths**

A macOS or Linux user may enable Claude Code's sandbox and find it off, because a managed `sandbox.enabled: false` turns off the personal setting. The same user's settings may also contain sandbox paths written in Windows style. Since version 2.1.353, released December 18, 2026, both conditions have produced warnings on those two systems. The command that reports them is `claude doctor`.